The build server for a language-learning app injects every stored secret into every job. A new Java job connects the team's Amazon S3 bucket to Claude, and although the team added an admin token for it, the SDK keeps authenticating with the app's ordinary API key.

That job calls the Admin API for customer-owned storage, a feature of Enterprise Frontier Safeguards (EFS, in beta) that holds Sealed Safety Data in your own bucket. These calls need an access token with the `org:admin` scope, placed in `ANTHROPIC_AUTH_TOKEN`. If `ANTHROPIC_API_KEY` is also present, the Anthropic SDK chooses the API key. The fix is to remove the key from this job's environment:

```bash
export ANTHROPIC_AUTH_TOKEN="<org:admin access token>"
unset ANTHROPIC_API_KEY
```

The PHP, Ruby and Rust SDKs make the same choice when both variables are set, so they need the same two lines.